**`appendOfflineAccess` in Claude Desktop gateway single sign-on**

`appendOfflineAccess` controls whether Claude Desktop adds the `offline_access` scope, which silent token refresh requires, when `bearerTokenType` is `"access_token"`. In that mode the app appends `offline_access` to whatever `scopes` value you supply, unless `appendOfflineAccess` is `false`. Leave the automatic append on for Entra ID, Okta, and Auth0. Turn it off when your authorization server answers `offline_access` with an `invalid_scope` error, and in that case list the provider's own refresh-token scope in `scopes`.